A term that a customer states but that never lands on the form is how it disappears between intake and the quote. The claude-for-manufacturing plugin guards against this with four inquiry-level fields on its intake form, filled in with the customer's terms as stated. Conflicts with the plant's standard get flagged, not quietly taken on. Unstated terms become null rather than an empty string and are entered in `missing_register`. The four fields are `payment`, `freight`, `packaging` and `liability`, grouped as commercial terms.